A mistake in a business proposal has a dollar value attached, because a proposal is a binding document. From that starting point, Anthropic wrote down the errors that cost a small-business owner either money or the job itself, such as an unwritten assumption, a missing "not included" list, or sending without explicit approval. That list is the gotchas reference file of the proposal-builder skill, which belongs to the Small Business plugin in the anthropics/knowledge-work-plugins repository on GitHub.